Artemis, a cybersecurity startup whose protection platform is built on Claude, is credited in Anthropic's case study with a 96% reduction in mean time to resolution, the average time taken to resolve a security incident. The case study says the platform eliminates multi-hour investigations. In their place, Artemis produces structured attack reports that cite their evidence, along with response options, in under five minutes.